Your Claude API key changes names on its way into a Kubernetes deployment of self-hosted Claude Managed Agents. It starts as `UPSTREAM_KEY`, typed over the `sk-ant-...` placeholder in a local `secrets.env` file protected with `chmod 600`. It ends as `ANTHROPIC_API_KEY` in the Secret `cma-server-upstream` in the `cma-server` namespace, where the server uses it for model calls. After the Secrets are created, the local file gets deleted. A different inference provider is also an option.